Wei develops a mobile app on a Mac and builds it with Bazel. After Claude Code runs a build for him, his own builds in another terminal can't reach the network, although his browser works fine. His workaround has been to restart the laptop.

A likely cause is a leftover Bazel server. Wei has Claude Code's macOS sandbox on, which restricts the commands that Claude runs. A Bazel server that Claude starts inside the sandbox keeps the user's own builds offline if it is left running.

Claude Code 2.1.359 (January 5, 2027) improved sandboxed Bazel on macOS: Claude is told to shut down the server it starts. Wei runs `claude --version` to see whether he has that release. If his builds go offline again after a sandboxed run, the Bazel server that Claude started is the thing to shut down.